**Q: Who do I ask for API access to report spend by project tag? And is the `ant` CLI I installed ages ago fine?**

Ask your organization's primary owner, who turns on the Analytics API and creates the key. For Usage and Cost Analytics API reports by project tag (beta, Claude Enterprise organizations only), you need an Analytics API key with the `read:analytics` scope. Don't borrow a parent organization's key: it can't report by project tag, the key-value label that an organization puts on a claude.ai project.

As for the old install, update it. If you make the request through an SDK or the `ant` CLI, you need the latest version of whichever one you use.